Elena runs an unattended reporting agent for a logistics firm and has set it to refuse anything that would prompt. She worries that it will now refuse to do any work, and she needs it to keep reading files.

The Claude Agent SDK's `dontAsk` permission mode leaves several paths open. Calls that need no approval in `default` mode, such as file reads inside the working directories, still run. Most calls that match an allow rule run too, as do most calls approved by a `PreToolUse` hook, her own code that can return `allow` for a tool call.

That `allow` has limits. It doesn't approve a file-reading tool's read from a network path, an `always_ask` tool call, or a recognized critical-path removal such as `rm -rf ~`. The check that recognizes those removals can miss some commands.